The user profile ID of an Enterprise Frontier Safeguards (EFS) customer belongs in the platform's customer record. It identifies the single user profile created for that customer; a customer who serves Claude to their own customers has two user profiles instead. The eligibility mark covers only that customer, so the profile is not reused for another one. A customer's user profile shouldn't change, and if a change is needed, it happens no more than once in any 30-day period.